A security analyst is asked in a meeting which safeguard satisfies which rule, who is responsible for each, and whether they work. She has no single list that shows all of this.

In the compliance-tracking skill of Anthropic's Operations plugin, that list is the control inventory, the first of four compliance tracking components. The skill gives it three tasks:

- Map controls to framework requirements
- Document control owners and evidence
- Track control effectiveness

The three tasks line up with the meeting's questions. Mapping shows which requirement a control serves, documenting names the owner along with the evidence, and tracking effectiveness addresses whether the control works. The frameworks that the skill lists as common are SOC 2, ISO 27001, GDPR, HIPAA and PCI DSS.